Planning a migration off a legacy model such as Claude Fable 5.1, whose current successor in the Fable line is Claude Fable 5.2, means knowing the model's lifecycle status and what Anthropic has committed to about its retirement. When an application uses several Claude models, all of them can be checked in one place: the Claude Platform page "Model deprecations", at https://platform.claude.com/docs/en/about-claude/model-deprecations.